Birdwatchers using a field-guide app ask about recent sightings near a particular marsh. The developer expects to write the plumbing that catches each lookup Claude wants, performs it and reports back.

With the Claude API's server tools, that plumbing is usually unnecessary. For `web_search`, `web_fetch`, `code_execution` and `tool_search`, Anthropic runs the code. The app's job in the common case is to enable the tool in the request and read the final answer, without taking part in the execution loop.

Two main exceptions still need handling. The first is a paused loop: the response has `stop_reason: "pause_turn"`, the work isn't complete, and the app re-sends the conversation, including the paused response, so that Claude can continue. The second is a turn in which Claude also calls a client tool, one that the app itself runs, such as a lookup in the user's personal sighting log.